A freelance web developer has told Claude Code three times this week to stop leaving debug output in her TypeScript files, and she wants that request turned into a standing rule. The hookify plugin, in Anthropic's GitHub repository anthropics/claude-plugins-official, is built for this. Its main command, `/hookify`, creates hook rules that prevent unwanted behaviors, and it can work from two starting points: explicit instructions from the user, or an analysis of the conversation.

The command takes one optional argument, a specific behavior to address. Because she knows exactly what bothers her, she names it:

```
/hookify Don't use console.log in TypeScript files
```

If she could not put the problem into words, she could run `/hookify` alone and have the conversation analyzed for behaviors worth preventing.